Four paths are offered when a research tool turns up little for a rule that a clinic memo needs. The query can be broadened, or another research tool tried. The web can be searched, on condition that results carry the `[web search — verify]` tag and are checked against a primary source before reliance. Or the work can stop with `[RULE TO VERIFY]` left in place. Claude is told to present these after reporting the result count and the tool used, under the `/legal-clinic:memo` skill of the legal-clinic plugin in Anthropic's claude-for-legal GitHub repository.